The `messages` list for the follow-up request in a Claude Messages API search-tool flow holds three turns in order: the user's question, Claude's assistant turn, and a user message containing the `tool_result` with citable `search_result` blocks. In this Python code, `messages` already holds the question, `response` is the first reply, `tool_use` its tool call and `tool_result` the list of search results.

```python
messages.append({"role": "assistant", "content": response.content})
messages.append({
    "role": "user",
    "content": [
        ToolResultBlockParam(type="tool_result", tool_use_id=tool_use.id, content=tool_result)
    ],
})

final_response = client.messages.create(
    model="claude-opus-5",
    max_tokens=1024,
    messages=messages,
)
```

`final_response` is the cited answer.